A network engineer allowed all subdomains of a vendor in an agent's signed limit, and now a request for one specific subdomain is refused. He wants to know which rules get a clean yes or no.

The openshell-policy quickstart in anthropics/claude-quickstarts proves each policy against that limit, called the ceiling. With NVIDIA OpenShell 0.1.2, an exact host under a wildcard-host ceiling rule gets `exceeds_boundary`, and the `agentpolicy` tool rejects it. Ceilings should use exact hosts.

The prover decides rules with `protocol: rest`, `enforcement: enforce` and either an `access` preset or `rules` with method and path. It also decides rules with no protocol or `protocol: tcp`, which name host, port and binary only. `agentpolicy` follows its answer in both cases, and a no-protocol or tcp rule inside a REST ceiling rule exceeds it. `tests/test_real_prover.py` pins these answers, and CI runs it.